**Why a built-in tool is missing from a Code session**

A built-in tool can disappear from Code sessions in Claude Desktop on 3P (third-party) for two reasons. The inference provider may not support it, in which case removal is automatic, as with WebSearch on Amazon Bedrock. Or an administrator listed it in `disabledBuiltinTools`. That key has two limits. It leaves a web tool in Code sessions when the tool was removed only outside Code. And while a `Read(…)` rule covers Claude's file tools, its reach over shell commands is only partial.